The `ant` CLI, Claude Platform's command-line tool, reports its version through `ant --version`. Set that output against the newest release at https://github.com/anthropics/anthropic-cli/releases to see whether you are current; signing in with the `org:admin` scope requires the latest version. Either of these commands installs it:

```bash
# macOS, Linux, WSL
curl -fsSL https://platform.claude.com/install/ant.sh | sh

# macOS, with Homebrew
brew install anthropics/tap/ant
```